**Generic filenames borrow their folder's name**

A file called just `agent.md` or `environment.yaml` says what kind of Managed Agents resource it is but nothing more, so it takes the name of the directory around it. That rule supports organizing a repository by agent instead of by resource type. A folder such as `agents/researcher/` holds `agent.md`, `environment.yaml`, a `vault.yaml` that declares `type: vault`, and deployment files following the pattern `deployment-<name>.yaml`. The Anthropic CLI's `ant apply` handles this one-directory-per-agent layout as well as the per-kind folders.